**Troubleshooting: The `Anthropic` NuGet Package Is No Longer the Client My C# Project Used**

**Situation.** A C# project was written against the NuGet package `Anthropic` at version 3.X or below. After the reference moved to version 10 or later, the team finds that the package holds a different SDK from the one they built on.

**Cause.** The package name changed roles. Releases of `Anthropic` numbered 3.X and below were the SDK built by the tryAGI community, not Anthropic's own library. Starting with version 10, the `Anthropic` package is the official Anthropic SDK for C#. Going from 3.X to 10+ under the same package name therefore replaces the community client with the official one.

**Diagnosis.** Look at the version in the project's package reference. A version of 3.X or lower means the code was using the tryAGI client. A version of 10 or higher means the project now has the official SDK.

**Fix if you need the former client.** The tryAGI SDK has moved to its own NuGet package, `tryAGI.Anthropic`. Update the project's package reference from `Anthropic` to `tryAGI.Anthropic` to continue using it.

**Fix if you want the official SDK.** Keep the reference to `Anthropic` at version 10 or later, since that is where the official C# SDK is distributed.